# Briefing: raw video frames in the Zoom Video SDK for Windows

Anthropic's knowledge-work-plugins repository on GitHub contains a partner-built Zoom plugin, a Claude plugin for planning, building and debugging Zoom integrations. Among its Windows Video SDK examples is "Raw Video Capture", which supplies C++ code for capturing raw YUV420 video frames from the Zoom Video SDK so that an application can process them itself.

**When it applies.** The example recommends the SDK's Raw Data Pipe whenever frame-level access is needed. It names four such cases: AI/ML video processing, custom video effects, recording to custom formats, and video compositing.

**How frames arrive.** The flow has three steps.

1. The application calls `GetVideoPipe()` and then `subscribe(resolution, delegate)` on the pipe. The delegate is the object that will receive the callbacks.
2. Each frame is delivered to `onRawDataFrameReceived(YUVRawDataI420*)`.
3. The application processes the frame through `GetYBuffer()`, `GetUBuffer()` and `GetVBuffer()`, which give access to its three planes of image data.

**What has to be written.** The delegate is a class derived from `IZoomVideoSDKRawDataPipeDelegate`. In the example it is called `RawVideoCapture`, and it overrides two methods:

```cpp
void onRawDataFrameReceived(YUVRawDataI420* data) override;
void onRawDataStatusChanged(RawDataStatus status) override;
```

Its header file includes `zoom_video_sdk_interface.h` and `zoom_sdk_raw_data_def.h` and uses the `USING_ZOOM_VIDEO_SDK_NAMESPACE` macro before the class declaration.